**Q: I'm writing my first MCP server. After it asks the client for more input and the client retries the call, can I just read the answers straight off the request?**

Check them first. In the Model Context Protocol's Multi Round-Trip Requests (MRTR) pattern, introduced in specification version 2026-07-28, your server asks for input by returning an `InputRequiredResult`, and the client retries the original request with the answers it gathered. Those answers arrive as an `InputResponses` object. Servers SHOULD validate two things about that data: that it is a valid `InputResponses` object, and that the information inside it can be parsed correctly. For example, if you sent an elicitation asking for a GitHub username, confirm that the response parses before your tool logic uses it.